**Q: I hooked an MCP server up to my Managed Agents agent, and when it tried one of those tools the session went idle with `requires_action`. What's it waiting for?**

It is waiting for your approval. MCP toolsets (`mcp_toolset`) in Claude Managed Agents default to the `always_ask` permission policy. Under `always_ask`, the session emits a `session.status_idle` event with `stop_reason.type: requires_action` and pauses until you send a `user.tool_confirmation` event. To let the call proceed, reply with the event ID of the `agent.mcp_tool_use` event that triggered the pause:

```json
{ "type": "user.tool_confirmation", "tool_use_id": "sevt_abc123", "result": "allow" }
```

With async tools, only the call that asks for confirmation waits, and `session.status_idle` might not come.